**Claude Sonnet 4.6 as a clicker on `computer_20251124`**

Claude Sonnet 4.6 uses computer use through the `computer_20251124` tool version, which requires the `computer-use-2025-11-24` beta header. Compared with Claude Opus 4.6 on that tool, it is more mechanically precise at clicking, and it is more robust when screenshots need heavy downscaling. Claude Opus 4.7 closes much of the distance. Its click precision is roughly comparable to that of Claude Sonnet 4.6, and because its resolution limit is higher, screenshots sent to it require less downscaling.